The Delegation-Diligence loop and the Description-Discernment loop operate as nested systems in Claude Academy's Teaching AI Fluency course. Delegation-Diligence sets the strategic direction, and its strategic decisions create a container. Description-Discernment works inside that container and fills it with rich, iterative interaction at the tactical level. The course presents the two loops as working together in this arrangement.